After a LinkedIn Ads audit, the findings can be turned into next steps with practical tests, owners and expected checks attached. In the LinkedIn Ads Optimizer – Automations.app plugin, which Automations.app offers through the Claude marketplace, that translation into an evidence-ranked, read-only action plan is handled by the skill named `linkedin-ads-action-plan`.